**Doesn't "remote browser" just mean a paid cloud browser service? I self-host, so I skipped those rules.**

The term is wider than that. For the beta browser toolset in the Claude Python and TypeScript SDKs, a browser is remote whenever it doesn't share a filesystem with the process that runs the SDK. A hosted browser service is one example. A browser in another container is a second, and a browser you reach at a DevTools URL is a third, so a self-hosted browser can easily qualify.

Three checks keep running in your own process for any of these: the URL policy, request interception, and your `confirm` approval callback. The shipped path checks are the ones that don't protect a remote browser, since they look at the SDK process's filesystem.